A server monitoring tool sends log excerpts to Claude for a short diagnosis, and occasionally asks for a long incident report. Its home-made throttle, written in mid-2024, adds everything sent and everything received into one running total per minute and pauses near a single ceiling.

That design mirrors a limit the Messages API replaced. On November 20, 2024, Anthropic updated the Messages API rate limits: the tokens per minute limit gave way to new input tokens per minute and output tokens per minute limits. Input tokens are what the request sends to Claude, and output tokens are what Claude generates. The throttle therefore needs two counters, each compared with its own limit. Large log excerpts press on the input side, and long incident reports press on the output side.